For a PHP energy-bill explainer, a developer wants a small sanity check before each request: does the tool definition that was just built contain the caller setting it was given? The project uses v1 of the Claude API PHP SDK, which sends API version `2026-10-21`.

In v1, the right thing to compare against is the enum case's `->value`. An enum case such as `AllowedCaller::DIRECT` can be passed in when building the object, but the SDK stores the value behind it, and that value is what the property returns.

```php
$tool = CodeExecutionTool20250825::with(allowedCallers: [AllowedCaller::DIRECT]);

in_array(AllowedCaller::DIRECT->value, $tool->allowedCallers, true);
```

Leaving off `->value` was correct in earlier versions, which kept the case as passed. In v1 that older form evaluates to false and raises no error, so the sanity check would report a problem that isn't there. The same pattern applies after using a setter such as `withAllowedCallers()`.